An engineer named Oskar likes to read the list of operations an integration exposes before he tries it. He is considering having Claude build automations on his team's platform and wants the exact names he might see in a session.

The marketplace listing for the Tines 3B connector publishes its tool names, and they include `create_workflow`, `edit_file`, `bash`, and `commit_changes`. Tools are the operations Claude calls when it works in a user's 3B tenant. The same listing describes a capability to build workflows directly: creating a workflow, authoring and editing its steps, running code in a sandbox to test them, checkpointing changes, and publishing. Oskar notes the four names in their exact form, with lowercase letters and underscores, so that he recognizes them when working with Tines 3B through Claude.